**Design note: the setup component of the MCP tunnel stack on Argo CD**

When the Claude Enterprise MCP tunnel stack is managed by Argo CD, its setup component writes the certificates to a Secret named after the Argo CD Application. The component runs on every full sync. Two conditions stop it: the chart value `setup.skip` is `true`, or you supply your own server certificate.

What later syncs require turns on who creates the certificates.

*With a setup token,* the repeated runs need no token. Once the component has succeeded a first time, it stops calling the API, so subsequent syncs go through without it.

*With your own CA,* two precautions apply.

The first concerns the Secret holding the CA. It must stay outside the Application's manifests. Inside them, an Argo CD prune or a cascading delete could remove it.

The second concerns the component itself. After the initial sync, add this to the chart values and sync once more:

```yaml
setup:
  skip: true
```

The reason is a limit on what the component can verify. It has no way to compare your CA or your domain with the tunnel. Suppose the CA's Secret or `tunnel.domain` changes and the component then runs. The running pods can receive a certificate that the tunnel rejects as untrusted. Setting `setup.skip: true` keeps full syncs from running the component, and it is switched off only for specific single syncs, such as the one that replaces the CA.